**When Claude Code's classifier cannot approve a protected-path write**

In `auto` mode, and in `plan` mode when commands are reviewed during planning, Claude Code sends writes to protected paths (repository state and Claude's own configuration, for example `.git`) to a classifier model. One kind of session takes approval of those writes out of the classifier's hands. That is a session launched with the `--restricted` flag, which requires Claude Code v2.1.248 or later:

```bash
claude --restricted
```